The Claude Tag Activity Feed holds events that a Bundle change records. A Bundle is a named set of access, such as connectors, repositories, plugins, credentials and domains, with optional instructions for Claude in Slack. The Claude Tag Activity Feed events reference is the place to look up which events a change produces. The Claude Tag API is in beta and available to Claude Enterprise organizations only.